A data engineer named Wen imports employee spending caps into a warehouse table. His first attempt treated the whole reply as a list and failed. His second attempt loaded only about twenty people from a much larger company.

Both symptoms come from the response shape of the Claude API's List Effective Spend Limits endpoint (`GET /v1/organizations/spend_limits/effective`), which is supported for Claude Enterprise organizations only, not Claude Console organizations. A successful HTTP 200 response is a JSON object with two top-level fields. `data` is the array of spend summary rows, and `next_page` is an opaque cursor that is either a string or `null`.

```bash
jq '.data' response.json
jq -r '.next_page' response.json
```

Wen should load the rows from `data`. When `next_page` holds a cursor, he passes it as the `page` query parameter of the next request. A page covers 20 members by default, and `limit` raises that up to 1000.